**Q: When I run /deposition-prep, does Claude invent its own layout for the outline each time?**

No. Step 4 of the `/deposition-prep` skill, part of the litigation-legal plugin in Anthropic's claude-for-legal GitHub repository, has Claude write the deposition outline from a fixed markdown template. The first item in that template is a work-product header, the label marking the document as attorney work product. Its wording isn't hard-coded in the skill. It comes from the "## Outputs" section of the plugin config and differs according to the user's role. The placeholder in the template reads:

```markdown
[WORK-PRODUCT HEADER — per plugin config ## Outputs — differs by role; see `## Who's using this`]

# Deposition Outline: [Witness Name]
```